After a hackathon, Mei Ling, an operations lead at a game studio, finds a dozen abandoned experimental add-ons cluttering her Anthropic organization. She has collected their IDs and wants a short Go script to clear them out.

The call she needs is `client.Beta.Organization.Plugins.Delete`, a beta method in the Anthropic Go SDK (anthropic-sdk-go) that deletes an organization plugin. It sends DELETE /v1/organizations/plugins/{plugin_id}. Its arguments are the context, the plugin ID string and a third value of type `anthropic.BetaOrganizationPluginDeleteParams`.

```go
// body is an anthropic.BetaOrganizationPluginDeleteParams
for _, pluginID := range pluginIDs {
	deleted, err := client.Beta.Organization.Plugins.Delete(ctx, pluginID, body)
	if err != nil {
		return err
	}
	fmt.Println(deleted)
}
```

The return type is `*anthropic.BetaDeletedPlugin`, not the `*anthropic.BetaPlugin` that `Plugins.Get` and `Plugins.Update` give back, so a logging helper written for `BetaPlugin` values does not accept it.